**Q: I've written plenty of prompts, and I see XML tags recommended for Claude. Do they just make things look tidy, or does Claude get something out of them?**

Claude benefits in two ways. First, the tags serve as clear delimiters that help it parse different content types, so it can separate code from documentation or instructions from data. Second, they improve Claude's ability to understand how the parts of a prompt relate to one another. In a debugging prompt, for example, `<my_code>` marks the thing to fix and `<docs>` marks the reference material. In a sales analysis prompt, `<sales_records>` identifies the data, keeping it distinct from the instructions that say how to analyze it.